Revising a draft again and again until a review passes, with a cap on the number of rounds, requires looping and branching. In Claude Managed Agents, the agent-written program that coordinates other agents can do both: it can repeat a step, and it can let an agent's result decide what happens next. This takes place within a named stage of the run, called a phase. The program is a workflow, part of the dynamic workflows beta.